The PMA Research Track, Step 2A.3a of the Clinical Trial Protocol skill in Anthropic's anthropics/healthcare repository, applies to Class III devices only. Claude is told to query the PMA Database for the device type and extract details from 3-5 approved PMAs: PMA number, device name and manufacturer; approval date, prioritizing recent approvals; clinical trial design (RCT, single-arm, sample size); primary endpoint and success criteria; pivotal study requirements (number of trials, duration); and post-approval conditions, if there are any.